# Decision guide: which compliance activity type answers your question?

Claude Platform's Compliance API exposes an activity feed at `GET /v1/compliance/activities`. Its `activity_types[]` query parameter filters by type and cannot be combined with `exclude_activity_types[]`. Start from what you want to know and pick the matching type.

**"Has anyone opened a usage report?"** Two reports have separate activities. Choose `platform_usage_report_claude_code_viewed` for views of the Claude Code usage report, and `platform_usage_report_messages_viewed` for views of the messages usage report.

**"What happened to a user profile?"** If the profile is gone, look for `platform_user_profile_deleted`, whose `user_profile_id` field holds the tagged ID of the deleted profile. If its Google-managed data controls may have been edited, look for `platform_user_profile_google_managed_data_controls_updated`. That activity also identifies the profile by its tagged `user_profile_id`, and it can include an `updates` array.

**"When did a new vault appear?"** Vaults on the API platform store credentials that agents use to reach external tools, and each one is scoped to a workspace. Use `platform_vault_created`, which gives a `vault_id` such as "vlt_01HX..." and optionally a `workspace_id`.

**"Was a credential added or taken away?"** The answer depends on which event you mean:

| Event | Activity type |
| --- | --- |
| Added to a vault | `platform_vault_credential_created` |
| Archived | `platform_vault_credential_archived` |
| Permanently deleted | `platform_vault_credential_deleted` |

Archiving and permanent deletion are recorded under different types, so a search for only one of them misses the other.

For example, this request lists deleted user profiles:

```http
GET /v1/compliance/activities?activity_types[]=platform_user_profile_deleted
```